Rosa has a rack of vintage coats on Etsy that she wants to clear before the weather warms. Trying one percentage after another is slow. What she wants is the floor: how deep a cut one coat can take while still leaving her a margin she has settled on.

For that, the Sale & Profit Check for Etsy plugin in the Claude marketplace includes the find-discount-limit skill. The seller chooses a profit or a margin to keep, and the skill finds the biggest discount the Etsy listing can take while keeping it. Rosa names the margin she wants on the coat, and the maximum discount is the answer. The skill is meant for three kinds of question: how much a seller can discount, the lowest price they can accept, and break-even for a sale.